**Is a timed-out Claude API request sent again from Python?**

It is, under default settings. The Anthropic Python SDK puts timeouts in the same group as connection errors and certain HTTP error statuses, all of which it retries automatically. A request that runs past its time limit is therefore retried twice by default, for three attempts in all, unless `max_retries` is configured differently. The exception that the SDK uses to report a timeout is `APITimeoutError`.